**`LITERALS` and `isTruncatedLiteral`**

`LITERALS` and `isTruncatedLiteral` are names in `parser.ts`, a file of the partial JSON parser vendored in the Anthropic SDK for TypeScript (`@anthropic-ai/sdk`). Together they recognize a literal, meaning a bare JSON keyword such as `null`, that has been cut off by the end of the text. An example of such a fragment is:

```
nul
```

A cut-off literal recognized this way is dropped. The allowance is narrow, since any other unknown word is rejected.